**Recipe: prototype a cited-answers bot on the `us` multi-region endpoint (Python SDK)**

This recipe targets Claude Models on Google Cloud (Google managed) through the `AnthropicVertex` client.

**1. Create the client.** The `region` argument decides the endpoint type. Passing `"us"` or `"eu"` gives a multi-region endpoint:

```python
from anthropic import AnthropicVertex

project_id = "MY_PROJECT_ID"
region = "us"  # or "eu"

client = AnthropicVertex(project_id=project_id, region=region)
```

The same argument accepts `"global"`, which selects the recommended global endpoint, or a single region name such as `"us-east5"`, which selects a regional endpoint. Regional endpoints serve only Claude Sonnet 4.6 and earlier models.

**2. Pick a model.** If the prototype is meant for the Fable family, the IDs are `claude-fable-5-2` (Claude Fable 5.2), `claude-fable-5-1` (Claude Fable 5.1) and `claude-fable-5` (Claude Fable 5). The Mythos family has limited availability: `claude-mythos-5-2`, `claude-mythos-5-1` and `claude-mythos-5` correspond to Claude Mythos 5.2, 5.1 and 5. Claude Mythos Preview is separate. It is a research preview for invited customers, described under Project Glasswing.

**3. Confirm the features.** A bot that cites its evidence can draw on the Messages API, citations, structured outputs, prompt caching and thinking, all of which this offering supports. Tool use is supported as well, including the web search, memory, text editor, Bash, browser use and computer use tools. Two features come with conditions: Resumable Messages is in beta, and fast mode works only on supported models.

**4. Check anything else.** For a feature not named here, open its own documentation page, which states whether Claude Models on Google Cloud (Google managed) supports it.